**Q: I'm fairly new to the Claude API, and some of my requests keep missing the prompt cache without any obvious reason. Is there any way to get the API to tell me why?**

Yes. On May 13, 2026, Anthropic announced cache diagnostics, a feature of the Claude API released in public beta. It is meant for the situation you describe: when a request misses the prompt cache (a cache miss), cache diagnostics reports where your prompt diverged from the previous turn. Anthropic's stated aim is that "a cache miss is no longer a guess." The feature works on Messages requests, where you ask for the diagnosis and the API reports the reason for the miss.